**Q: Before I connect it, my understanding is that the Caffeine connector won't delete or alter one of my projects without checking with me. Have I got that right?**

You have. Caffeine's listing in the Claude marketplace separates two kinds of action. Read-only actions run seamlessly, while anything that creates, changes, or deletes a project always asks first. The confirmation therefore covers making a new project as well as modifying or removing an existing one. There is also a prerequisite: the Caffeine connector for Claude requires a caffeine.ai account. Caffeine is the AI app builder that creates and hosts web apps from plain-language descriptions.